A developer of a data-cleaning dashboard has given her Claude Fable 5 agent a `send_to_user` tool, a client-side tool for showing the user a message mid-task. The first call arrives carrying a SQL snippet, and she is unsure what her handler should do. Should it reformat the snippet, or send something substantial back to the model?

The handler has two small jobs. It renders the tool input directly in the dashboard UI, because the input's `message` field is the content to display. Then it returns a simple acknowledgement as the tool result, and the agent carries on without having ended its turn.

This route works for exact content because tool inputs are never summarized. The SQL snippet that Claude puts in `message` reaches the application intact, so displaying it unchanged shows the user precisely what was written.